A Claude Code session is one run of `claude` in a directory, but a task can involve files that are stored in another directory. You can give Claude file access to that extra directory from inside the session, and the access applies to that session. The built-in command that does this is `/add-dir`.